**How to build and check a filter audience with Common Room's contact-actions skill**

A run of the contact-actions skill in the Common Room plugin takes exactly one kind of audience: 1–50 named contacts, or a segment, filter or signal of up to 1,000 contacts. These steps cover the second kind, called a filter run.

1. Translate the request into a contact filter. "Visited the pricing page this week" becomes contact web visits to /pricing in the last 7 days. "High intent" uses lead score percentile, intent topics or the workspace's intent score. "Attended the webinar" uses activity type and date, or the segment the list was saved to. "At ICP accounts" uses organization filters for the ICP, the kind of customer the company sells to. An ambiguous signal such as "engaged contacts" calls for proposing a concrete filter and confirming it.
2. Verify field names and values with commonroom_get_catalog. The skill forbids guessing them.
3. Add the default exclusions unless the seller says otherwise, and list them: customers (for net-new outreach), teammates, unreachable contacts who lack the email a sequence needs or the phone a call list needs, and contacts sent to a sequence in the last 30 days where the workspace exposes that as a filter. An exclusion that can't be expressed as a filter must be mentioned, never skipped silently.
4. Run commonroom_list_objects with the final filter and `"recordCount"` in properties to get the total.
5. Show the count, a plain-language summary of the filter, the exclusions, and 5–10 sample rows, each with the signal that qualified it.
6. Adjust the size. More than 1,000 matches must be narrowed, because the action would refuse the run. With fewer than 5 matches, offer to widen the audience.